`error.details.error_code` is the place in the error body where a message thread failure (beta, Messages API) reports its code, such as `thread_not_found`. Python code catches `anthropic.APIStatusError` and reads the value defensively, first confirming that `e.body` is a dict and then allowing for missing levels.

```python
def error_code(e: anthropic.APIStatusError) -> object:
    body = e.body if isinstance(e.body, dict) else {}
    return ((body.get("error") or {}).get("details") or {}).get("error_code")
```

If any level is absent, the function returns `None` instead of raising.